**I always figured Haiku meant a smaller context window. Is that the trade-off with Claude Haiku 5.5?**

Not for this version. Claude Haiku 5.5 has a 1M-token context window and 128K max output, the same figures as Claude Fable 5.2, Claude Opus 5.6 and Claude Sonnet 5.6. Pricing starts from $0.10 per million input tokens and $0.50 per million output tokens, so treat those as starting rates. Its default effort on the Claude API is `medium`, and its reliable knowledge cutoff is June 2026.

One spec reads differently. Claude Haiku 5.5's thinking is listed as adaptive, where the model decides how much to think, but it lacks the "always on" label attached to Claude Fable 5.2, Claude Fable 5, Claude Opus 5.6 and Claude Sonnet 5.6.